**Will EFS behave identically on Bedrock and in Anthropic's description?**

*Same feature name, so I'm expecting the same controls and the same retention on Amazon Bedrock as Anthropic documents for Enterprise Frontier Safeguards. Safe assumption?*

Not while the beta lasts. Enterprise Frontier Safeguards (EFS) on Amazon Bedrock is in beta, and two areas can diverge from Anthropic's EFS guide during that time: some of the controls, and data retention. When a decision of yours depends on either one, ask AWS how it works on Bedrock. AWS is also where access and setup happen for this platform, and its setup guide at https://docs.aws.amazon.com/bedrock/latest/userguide/anthropic-efs-enterprise-data-controls.html is the one to use for storage, keys and Safety Cases.